**Decision guide: five design choices behind Caylent Accelerate**

Caylent, an AWS Premier Tier Services Partner, built Caylent Accelerate to run database migrations and related work with Claude agents. Each question below is paired with the choice Caylent made and its stated reason.

**Which models are eligible?** Only those on Amazon Bedrock qualified, since Accelerate runs through Bedrock inside customers' own AWS environments. Everything else was ruled out before testing.

**Which eligible model wins?** Caylent compared frontier models and fine-tuned open-source models on three criteria: security, enterprise suitability and task performance. By Caylent's account, Claude stood out at following instructions, generating code across database dialects and reasoning over long migration contexts. The team named reliability as the deciding factor, because inconsistent outputs are expensive in production.

**Where should orchestration logic live?** Caylent put it in prompts rather than application code. It picked the Claude Agent SDK, a set of tools for building agents on top of Claude Code, over heavier orchestration frameworks whose extra abstraction the pipelines did not need. The SDK let the team write agent behavior directly in markdown, which the team said made Accelerate "faster to build, easier to iterate, and simpler to debug."

**How is the work split among agents?** Each workflow is a pipeline of specialized Claude agents: an inventory parser, a dialect translator, a guardrail validator and a summary generator. An agent receives only the tools its stage needs. An orchestrator moves work between the agents and assigns a model per task, with Haiku for high-volume parsing and Sonnet for synthesis and executive output.

**What should a model not do?** Precision tasks go to deterministic scripts. Claude takes whatever requires reasoning, judgment or language, which the team said is most of the work. Edge cases and final output are validated by engineers.